Six protocol sections done and six still to write is the state of a draft once Step 2 of the clinical-trial-protocol skill (anthropics/healthcare repository) finishes. The skill has Claude record that split, along with `step_2_status` as "completed" and both `step_3_status` and `step_4_status` as "pending":

```json
"protocol_status": "foundation_complete",
"sections_completed": [1, 2, 3, 4, 5, 6],
"sections_pending": [7, 8, 9, 10, 11, 12]
```

These progress fields live in `waypoints/02_protocol_metadata.json`, the tracking file that the Protocol Foundation step creates.